Triggering accuracy, in the evaluation of Agent Skills for Claude, measures whether a Skill activates for the right queries and stays inactive for unrelated ones. A Skill fails here if every mention of a spreadsheet sets it off, even when the user only wants to discuss data. Isolation behavior is a separate dimension that measures whether the Skill works correctly on its own. A Skill that references files missing from its directory fails that check.